# Briefing: who does what in `/create-docker-mcp-tunnel`

**Purpose.** `/create-docker-mcp-tunnel` is a command in the mcp-tunnels plugin (repository anthropics/claude-plugins-official). It runs the MCP tunnels quickstart end to end, finishing with Claude able to call a private MCP server through a tunnel that Anthropic operates. The approach is Docker Compose plus manually supplied credentials, intended as the quickest route for local testing. The optional argument is a deployment directory; the default is `./mcp-tunnel`.

**Division of work.** Claude runs the local commands. The user performs the actions that can only be done in the Claude Console, namely creating the tunnel and uploading the CA (certificate authority) certificate.

**Instructions to Claude.** The command asks Claude to be "a careful operator": explain each step briefly, run the commands, check the output, and stop with a clear diagnosis if something fails. Its allowed tools are Bash, Read, Write, Edit and AskUserQuestion.

**Claude's first task.** A preflight check reports what is missing before anything else happens:

```bash
docker --version && docker compose version && openssl version
```

Docker, Docker Compose and OpenSSL 1.1.1 or newer are all required.

**The user's first task.** In the Console, the user selects Manage → MCP tunnels → New tunnel, names the tunnel, and keeps "Set up programmatic access" switched off, since this quickstart uses manual credentials. The Connection section then provides a Domain, such as `abcd1234.tunnel.anthropic.com`, and a Token shown by clicking the eye icon.

**Platform note.** The command's certificate-generation commands are for Linux and macOS. Claude is told to offer Windows users the PowerShell variant from the quickstart.